Short on time, an IT audit senior at a distributor wonders how many times she must check that the order system stops customers from exceeding their credit limits. The software applies the rule without anyone intervening.

For such automated controls, the audit-support skill in Anthropic's finance plugin gives a conditional answer. Design testing confirms that the system configuration enforces the control as intended. For operating effectiveness, one test is typically sufficient for the period if the system configuration has not changed.

That single test does not stand alone. It is supplemented by testing of IT general controls (ITGCs) over change management, which govern how system changes are approved, tested and validated. She must verify that those change management ITGCs are effective. If the system changed, she re-tests the control. So she confirms the configuration, runs one test, and then examines change management before relying on the result.